**Picking a model whose usage a customer pays for**

A product that charges Claude API requests to its customers' Claude organizations can choose from five model families:

| Family | Model IDs |
| --- | --- |
| Fable | `claude-fable-5-2`, `claude-fable-5-1`, `claude-fable-5` |
| Mythos | `claude-mythos-5-2`, `claude-mythos-5-1`, `claude-mythos-5`, `claude-mythos-preview` |
| Opus | `claude-opus-5-6`, `claude-opus-5-5`, `claude-opus-5`, `claude-opus-4-8`, `claude-opus-4-7`, `claude-opus-4-6`, `claude-opus-4-5-20251101` |
| Sonnet | `claude-sonnet-5-6`, `claude-sonnet-5-5`, `claude-sonnet-5`, `claude-sonnet-4-6` |
| Haiku | `claude-haiku-5-5`, `claude-haiku-4-5-20251001` |

These IDs make up the supported model list for Linked billing, which is in beta on the Claude API.